**Checklist for getting an artifact out of a session?**

*Terse version please. Claude Managed Agents: what must be true for a generated file to be downloadable?*

Check three conditions:

1. The agent has the `write` tool enabled, or `bash`. It needs one of them to create output files.
2. The file is written to `/mnt/session/outputs/`. That is the directory whose contents session-scoped `files.list` and `files.download` calls in the Files API capture.
3. The session is not on a self-hosted sandbox (an environment with `config: {type: "self_hosted"}`). Such a sandbox has no `/mnt/session/outputs/`, and its worker doesn't upload deliverables, so you collect the files yourself.

The session-scoped list call also needs the `managed-agents-2026-04-01` beta header.